A checklist copied into a team wiki says one thing about upgrading the Python client for Claude, and a colleague's notes say another. The developer of a concert-ticket support bot has to decide which to trust before merging the upgrade.

Neither has the final word. For the `anthropic` Python SDK's upgrade from 0.x to 1.x, the authoritative change list is the `MIGRATION.md` file in the SDK's repository. The developer fetches that file and compares it with both lists. Wherever another guide disagrees with `MIGRATION.md`, the developer follows `MIGRATION.md` and records the disagreement in the write-up of the upgrade, so reviewers can see which instruction was applied. Summaries remain useful for the broad picture, such as the removal of long-deprecated surface, the move from `httpx` to `httpx2` and the Python 3.10 minimum.